A museum's education director, Kofi, has 18 staff and must group them for the coming season. One draft keeps 15 together and leaves three on their own, and he is unsure whether that split will work.

Team size is one of the healthy org benchmarks in the org-planning skill, part of the human-resources plugin in Anthropic's knowledge-work-plugins repository. The skill gives 5-9 people as a healthy team size. It warns that a team of fewer than 4 is lonely and that a team of more than 12 is hard to manage.

Kofi's draft trips both warnings, since three is under 4 and 15 is over 12. Two teams of nine or three teams of six would put every group within the skill's range of 5-9 people.